**`CLAUDE_CODE_RESTORE_CONFIG_FROM_BACKUP`**

`CLAUDE_CODE_RESTORE_CONFIG_FROM_BACKUP` is a variable that Claude Code 2.1.348 introduced on December 15, 2026. It changed how `claude -p` handled a damaged `~/.claude.json` file. With the variable set, the run restored that file from its newest good backup and did not exit. The release tied this behavior to `claude -p` specifically, and only when the variable was set.